**Reading the orchestration Claude wrote after a run**

To inspect how Claude organized a dynamic workflow once it has finished, open the saved script. The JavaScript that coordinated the agents is a real artifact: the Claude Code runtime persists it as a file you can read, edit, save and re-run. Its location is reported in the `Workflow` tool result, which an Agent SDK program can record while streaming. The file sits in your session's directory under `~/.claude/projects/`. Dynamic workflows are available from Claude Code v2.1.154.